Devon builds the storefront for an online bookshop. His manager has asked for a feature that suggests titles to a reader, and later a tool that answers questions using the shop's own documents. He is browsing the Claude plugin marketplace and wonders which plugin was made for this kind of work.

The listing for the Pinecone plugin for Claude Code names its audience. It describes the plugin as aimed at developers building semantic search, RAG applications and recommendation systems. Semantic search finds results by meaning; RAG stands for retrieval-augmented generation, where a model's answers draw on retrieved data; a recommendation system suggests items. Devon's title suggestions fall under recommendation systems, and his document-answering tool falls under RAG. Both projects match the uses the listing names, because the plugin integrates the Pinecone vector database into Claude Code.